A gap of 229 input tokens separates two model generations when they use Claude's text editor tool. Claude 4.6 and earlier models take 745 additional input tokens for it, whereas Claude 4.7 and later models, along with Claude Mythos Preview, take 974. The tool version is identical in both cases: `text_editor_20250728`. There is no special rate for it, so these tokens and the rest of the request follow the selected model's normal input and output prices.